**Questions and answers: third-party cookies on Anthropic websites**

*Is every third-party cookie a marketing cookie?*
No. Anthropic classes cookies from Stripe, Cloudflare, Google, Intercom and YouTube as necessary, the category that provides basic functionality and cannot be refused.

*Which outside companies set necessary security cookies?*
Cloudflare sets `__cf_bm` for 30 minutes and `cf_clearance` for 1 year. Stripe sets `__stripe_mid` for 1 year. Google sets various functionality and security cookies on `.google.com`, with various lifespans.

*What are the Intercom cookies for?*
All three appear on `.anthropic.com` and `.claude.ai`. `intercom-device-id-#######` serves functionality and security for 9 months. `intercom-id-#######` and `intercom-session-#######` hold support preferences for 1 week each.

*How long do YouTube's cookies last?*
On `.anthropic.com` and `.claude.com`, `YSC` lasts for the session. Four last 6 months: `VISITOR_INFO1_LIVE`, `VISITOR_PRIVACY_METADATA`, `__Secure-YNID` and `__Secure-ROLLOUT_TOKEN`. The longest-lived, at 13 months, are `__Secure-YEC` and `__Secure-YENID`.

*Who sets marketing cookies?*
Google, Facebook, Reddit, TikTok, Twitter and Microsoft do. Every marketing cookie is third party and has the purpose of targeted marketing. Google therefore appears among both the necessary and the marketing cookies.

*Which marketing cookies come from Facebook, Reddit and TikTok?*
These sit on `.anthropic.com` and claude.ai. Facebook has `_fbc` (2 years) and `_fbp` (90 days), Reddit has `_rdt_uuid` and `_rdt_cid` (1 year each), and TikTok has `_ttclid` (90 days).